A help-desk ticket reaches Devon: a paralegal closed the Windows account picker in Claude Desktop on 3P, expected a web page to appear instead, and got nothing. Devon knows that `browserFallback` is set to `true` in the firm's `inferenceGatewayOidc` object, so he suspects a bug.

The app is working as designed. The fallback covers cases where the OS identity broker (the operating system's built-in Microsoft sign-in component) is missing, reports a fault, or can't use the `issuer`. The browser stays closed when the user cancels the brokered sign-in, lets it time out, or is offline. Closing the picker was a cancellation.

The fallback also applies only to sign-ins using `inferenceGatewayOidc` or `inferenceIdpOidc`, on Claude Desktop 19.28495.1 or later. Microsoft Foundry sign-in and Workforce Identity sign-in have no browser fallback at all.